**What format do file hashes take in an MCP skill listing?**

*I'm building an MCP server that serves Agent Skills, and each file needs a `digest`. Which algorithm, and how do I write it?*

Use SHA-256. SEP-2640, the MCP Skills Extension proposal (created 2026-04-23, status Final), defines a digest as the SHA-256 hash of a file's raw bytes, written as `sha256:{hex}`, where `{hex}` is 64 lowercase hexadecimal characters. A skill is a directory containing at least a `SKILL.md`, and its entry has a `resources` array listing its files. Every item in that array carries the digest of the file at its own `uri` (hex shortened here):

```json
{
  "uri": "skill://pdf-processing/SKILL.md",
  "digest": "sha256:d5e6f7a8...",
  "size": 5120
}
```